Giving a Zoom Phone user a number is done with `POST /phone/users/{userId}/phone_numbers`, and taking the number away again is done with `DELETE /phone/users/{userId}/phone_numbers/{phoneNumberId}`. Both paths run through the user, under `/phone/users`. According to the Zoom Phone API endpoint inventory in the Zoom plugin of Anthropic's knowledge-work-plugins repository, the operation IDs differ in capitalization: the POST call is `assignPhoneNumber` and the DELETE call is `UnassignPhoneNumber`.